Quality may already be acceptable in a Claude-powered app whose requests cost too much or take too long. Hill-climbing on an eval can serve that case by driving one of those numbers down while the headline metric stays within noise of its baseline. The number being reduced has to be tracked even if nobody selected it as a display column in build-eval, where the eval was set up. Add `latency_s` when chasing speed, or `cost_usd` when chasing spend, to `perf_fields` in the state file `_state.json`. These two options are the latency goal and the cost goal.